Consider a developer on AWS who plans to use Claude Opus 4.8 and wants to estimate Messages API prompt sizes before sending. Amazon Bedrock (bedrock-runtime) will not serve this need, since its token counting list stops at Claude Haiku 4.5, Claude Sonnet 4.6, Claude Opus 4.5 and Claude Opus 4.6. The same holds for every model outside those four. The developer gets token counting on Amazon Bedrock or on Claude Platform on AWS, both of which support all models.